Claude Haiku 5.5 narrows the choices for refusal fallback, the practice of resending a request to a different model after a safety classifier declines it. Client-side fallback works, as one setting on the SDK client (in beta, with each retry a separate request). Retry logic that you write yourself also works. Server-side fallback, where the API retries inside one request, does not. Haiku 5.5 refusals also carry no fallback credit, the credit redeemed to avoid paying for a second cache write.